An engineering lead agent in Claude Managed Agents (beta) can keep the agent toolset while going without web access. That choice is not made in the `multiagent` block, where the roster lives. The toolset entry sets an `auto` permission policy in `default_config`, and its `configs` list disables the two web tools by name. The entry belongs in the coordinator's own `tools` list, shown in Python:

```python
tools=[{
    "type": "agent_toolset_20260401",
    "default_config": {"permission_policy": {"type": "auto"}},
    "configs": [
        {"name": "web_fetch", "enabled": False},
        {"name": "web_search", "enabled": False},
    ],
}],
```